A workflow that sends six requests to the Claude API waits six separate times for a response to start. Dropping some of those requests removes whole waits, and making each response start sooner trims every wait that remains. These two options, fewer calls and a shorter time to first token, are among the five ways to shorten a task. Both come from the first product in the approximate task-time equation: calls × time to first token, which is added to output tokens ÷ output speed and to everything else outside the model.